`retry_status` with the type `exhausted` on a `session.error` event doesn't by itself mark a stop in Claude Managed Agents (beta) with async tools. The cause matters. If the error occurs because the thread isn't allowed to run or to use its model, the server ends the thread's scripts and closes their calls. The server does the same when the Messages API can't accept an image, a document, a URL, or a file, but only on a subagent's thread. On the primary thread, an error about that content is a stop.